**Git-based entries in the `From claude.ai:` section**

The `From claude.ai:` section in the output of Claude Code's `claude plugin marketplace list` can include git-based marketplaces shared through claude.ai. For each of those it prints a source. Add such a marketplace by that source with the normal command, `claude plugin marketplace add` in the shell or `/plugin marketplace add` in a session. The `--claudeai` flag, which adds a claude.ai marketplace by name, is not used for these entries.